# Design note: from a one-laptop pilot to a fleet on Claude Platform on AWS

**Context.** We piloted Claude Desktop on 3P, the third-party inference setup of Claude Desktop, against our Claude Platform on AWS workspace. The pilot laptop was configured through **Developer > Configure Third-Party Inference…**, with **Inference provider** set to **Claude Platform on AWS** and **Credential kind** set to **Static API key** in the **Connection** section. After we filled in the connection fields, **Test connection** passed and reported the number of models found, and we clicked **Apply Changes** and **Save & Restart**.

**Problem.** The app's route to other devices is to reopen that window, click **Export**, and deploy the file with MDM. With a static key, the exported file stores the key as plain text, so deploying it would copy the key onto every device.

**Options.** For many devices, the supported choices are AWS sign-in or a helper script that prints a short-term key.

**Decision.** We will use the helper script. The in-app flow matches the pilot's, except that **Credential kind** becomes **Helper script** and each device needs the script. We will run **Test connection** again before exporting.

**Readiness checks.**

- Every device needs Claude Desktop 19.9903.0 or later.
- The workspace ID and region should match what the AWS Console lists under **Claude Platform on AWS > Workspaces**.
- Outbound web identity federation is turned on once for the AWS account, so the pilot already covered it, provided the fleet uses the same account.